After months of building scripts and habits around one coding agent, a developer-tools lead worries that adopting a new environment would force his team onto the vendor's own agent.

Warp lets users choose their preferred models and coding agents, according to Anthropic's Warp case study. Customers can use Oz, Warp's cloud agent orchestration platform, to start and steer either Claude Code agents or Warp Agents, and can select the model that best meets their needs. Olivia Johnston, Senior Product Marketer at Warp, said that for a lot of customers the best place to build with agents means "giving them the flexibility to choose their favorite coding agent." She gave the reason: "They've invested in tooling and want help building automations, but they want to keep using what they already have."